During a maintenance window, a gateway administrator wants to lift the limit on which agencies' Claude for Government accounts work from her network. She clears the text in the rule's value field, leaves the rule running, and finds that requests now fail with HTTP 400.

For a Claude for Government tenant restriction, an empty header and a missing header are different things. The restriction is an allowlist that the proxy injects as the `Anthropic-Allowed-Tenant-Ids` header. A request with no such header at all is not restricted. A request with the header present but empty is treated as malformed and rejected with HTTP 400 and the error code `tenant_restriction_header_invalid`.

To lift the restriction, she has to stop the proxy from sending the header. Nothing needs switching on the Claude for Government side, because the header's presence alone activates the check.